**Comparison: StudyFetch for Students and for Teachers**

StudyFetch, an education company that builds on Claude, serves both students and teachers. Anthropic's case study on the company lists different capabilities for each group.

| | Students | Teachers |
|---|---|---|
| Materials | Summaries of lectures, textbooks and course materials; study guides and notes | Ability to assign targeted study materials |
| Assessment | Personalized practice tests based on course content; practice questions with detailed explanations | Tracking of student progress |
| Feedback | Real-time feedback on their responses | AI-powered analytics on class performance |

Students also get flashcards generated for spaced repetition, a method of reviewing material at intervals so that it is retained. Much of the student column depends on content processing, in which the platform analyzes and summarizes course content. With Claude, StudyFetch handled thousands of lectures and course materials daily.

Both groups also asked the company for more, in different directions. On the student side, the request was for languages. Esan Durrani, StudyFetch's CEO and co-founder, said, "Our global expansion happened organically." The company saw thousands of requests for multiple language support and, in his words, "we knew we had to serve these students." StudyFetch supports learning in over 20 languages and reaches far beyond the US.

Teachers asked for deeper classroom tools. Durrani said they took to StudyFetch beyond the company's expectations, and that "They're asking for more ways to integrate AI-powered feedback and analytics into their teaching."